**Can my Python `can_use_tool` function just return True or False?**

*First project with the Claude Agent SDK, and I'm not sure how to say yes or no.*

The callback returns a result object instead of a boolean. To allow the call, return `PermissionResultAllow(updated_input=input_data)`, and the tool executes with the original or modified input. To deny it, return `PermissionResultDeny` with a message. The tool then doesn't execute, and Claude sees the message. Both classes and `ToolPermissionContext` are imported from `claude_agent_sdk.types`:

```python
from claude_agent_sdk.types import (
    PermissionResultAllow,
    PermissionResultDeny,
    ToolPermissionContext,
)


async def can_use_tool(
    tool_name: str, input_data: dict, context: ToolPermissionContext
) -> PermissionResultAllow | PermissionResultDeny:
    response = input("Allow this action? (y/n): ")
    if response.lower() == "y":
        return PermissionResultAllow(updated_input=input_data)
    else:
        return PermissionResultDeny(message="User denied this action")
```

Here any answer other than `y` (or `Y`) counts as a denial.